Server-side compaction is the primary strategy on the Claude API for managing context in long-running conversations, and it fits most use cases. Context editing, a beta feature that selectively clears specific content from conversation history, has a narrower role. It suits particular scenarios in which a developer needs finer control over exactly which content gets cleared, such as old tool results or thinking blocks from earlier turns.